**Q: Hi all, first week with Claude Code's self-hosted Agent Proxy. A session tried to reach one of our hosts and got a 403 starting with "request blocked: no rule allows host". I thought I'd allowed it already?**

Hosts are allowed in bundles, and what counts is whether the bundle applies to that particular session. One cause of a 403 whose body starts with `request blocked: no rule allows host` is that the host isn't allowed in any bundle that applies to the session. If sessions should reach the host, do two things: allow it in a bundle, and check where that bundle applies. Since you believe you already allowed the host, the second check is the one to look at closely.